# Onboarding Letter: Where Our Claude API Agent Spends Tokens

Welcome to the team. Our warehouse agent calls Claude through the Claude API with a large tool library, and three habits keep its tool use affordable.

First, leave `tools` alone once a conversation has begun. The array sits at the very front of the prompt prefix, which is the leading part of the request that prompt caching reuses. Any edit there invalidates the whole cache, so the array normally stays fixed for as long as the conversation lasts.

Second, do not load every definition. A question about one shipment needs a few of our tools and ignores the rest. The server-side tool search tool lets Claude discover what it needs from the library, so the full set of definitions never has to sit in the context window. Discovered schemas are appended to the request, not swapped in, which is why the cache survives. The other cache-preserving option is mid-conversation tool changes, a beta feature that needs a beta header and is not available on Claude Sonnet 5. There, our application decides to add or remove a tool between turns. Tool search is for discovery by Claude, and tool changes are for control by us.

Third, watch for long chains of calls. In standard tool use, Claude calls a tool, receives the result in its context, reasons, and calls again. Each cycle adds latency and tokens, and most of that intermediate data is never needed later. Programmatic tool calling is the recommended choice for such chains: Claude writes a script that makes the calls from the code execution container. It also suits bulky results. When the inventory tool returns every item in a depot, the script can keep only the low-stock rows, and just that final output reaches Claude.